Halfway through a Claude Code session, Jun's small bug fix grows into a rework of several services. He wants Claude to start coordinating the bigger job without restarting, then return to normal afterward.

Ultracode, the Claude Code setting under which Claude orchestrates dynamic workflows for substantive tasks, can be switched mid-session:

```
/effort ultracode
/effort ultracode off
```

The first command turns it on for the current session and the second turns it off. Jun can also open the `/effort` slider, press `Tab` to flip the **Ultracode** toggle, and press `Enter` to apply it. The `off` form and the slider toggle both require Claude Code v2.1.284 or later. Ultracode is unavailable if workflows are turned off or the model doesn't support `xhigh` effort.